**Orchestrator plus subagents on Claude: is the per-task cost limit checked per agent or overall?**

Overall. In a latency search run on an eval, the cost limit per task applies to the whole configuration, which means the main model's settings and the subagents' settings together.

The subagents' model and effort are a separate axis of the search. Don't assume they should mirror the main agent. Search them the same way you search the main model: lay out the current-generation models that your account can call and the effort levels each accepts, then measure them on your tasks. When you judge whether a setup is affordable, compare its total cost per task, subagents included, with the limit.